A changed thinking type, a forced tool call and a prefill are three Claude Messages API request choices that clash with thinking, the reasoning Claude does before it answers. They fail in different ways. Forcing a tool call or prefilling the start of Claude's reply means that thinking is skipped or the request returns an error. The thinking type is the `type` value in the `thinking` field, such as `"adaptive"`. Switching it from one request to the next makes cached messages miss the prompt cache.